The Platform Zero Data Retention terms, when accepted for Claude organizations that are linked in the Verification Portal, place a role requirement on the person accepting. That person must be an admin of each linked organization. Organizations on three platforms are exempt from the requirement: Claude Platform on AWS, Claude Models on Google Cloud (Anthropic managed), and Microsoft Foundry. The acceptance itself happens once, in an organization on the Claude API.